A long list of questions in one message can overwhelm the person who asked for a skill. The remedy is to lead with the questions that matter most and to ask further ones in follow-ups when they are needed. Questioning can stop when it is clear what functionality the skill has to support. Both the pacing advice and this stopping point are instructions to Claude in Step 1, "Understanding the Skill with Concrete Examples," of the skill-creator guide shipped with Anthropic's plugin-dev plugin.